`stop_reason`, `tool_use`, `tool_result`, `tool_use_id` and `is_error` are the names a developer works with when writing a Claude API tool-use loop by hand. The `stop_reason` field on a response shows whether Claude wants a tool run. A `tool_use` block holds the request: tool name, unique `id` and `input`. A `tool_result` block carries the output back. Its `tool_use_id` repeats the `id` of the request it answers. The `is_error` flag marks a result as a failure instead of a success.